The `admin` feature of the `anthropic` crate turns on Admin API support in Anthropic's beta Rust SDK for the Claude API. Enable it in addition to the normal installation:

```bash
cargo add anthropic --features admin
```

One interaction matters for keys that aren't scoped to a single workspace. Such keys can name a workspace through the `anthropic-workspace-id` header, set as a default on the client. The Admin API refuses that header, so a client carrying it as a default is unsuitable for Admin API calls.